Before a migration, the platform engineer at a freight-tracking company wants search strings that find every place a Claude client gets built. The gateway is in Go, the billing service in Java, and the route optimizer in Rust.

All three are moving from Claude Models on Google Cloud (Google managed) to Claude Models on Google Cloud (Anthropic managed), the Claude API run by Anthropic and reached through a Google Cloud project. Each SDK has its own pair of names:

| SDK | Search for (Google managed) | Replace with (Anthropic managed) |
|---|---|---|
| Go | `vertex.WithGoogleAuth()` | `googlecloud.NewClient()` |
| Java | `VertexBackend` | `GoogleCloudBackend` |
| Rust | `vertex::ClientBuilder` | `google_cloud::Client` |

The imports change along with the client creation, and the package that provides the new client is installed first. The new client reads the project and workspace ID from environment variables.